To catch YAML parse errors and schema violations in a plugin's `hooks/hooks.json` and in its skill, agent and command frontmatter, Claude Code users can run `claude plugin validate`, which gained those checks in 2.1.77. Copying an earlier assistant reply became possible in the same version through an optional index: `/copy N` takes the Nth-latest response. Version 2.1.77 also renamed a command, keeping `/fork` as an alias for the new name, `/branch`.